"By cost center and employee ID" is the matching instruction in a headcount reconciliation prompt for Claude Cowork. Paired with the names of the three sources, which are the HRIS (the HR roster system), the headcount plan, and the general ledger (GL), it tells Claude exactly how the tables join. A good prompt for this task states how records should be matched.